**The Sanity Connector for Claude: An Overview**

Sanity appears in the Claude marketplace as a connector, an integration that a user adds to Claude so that Claude can work with their Sanity content. Its one-line summary reads "Create, query, and manage structured content in Sanity," and the user does all three of these things directly from Claude.

The marketplace listing describes two broad kinds of work. The first concerns content that already exists. A user can run content audits, update documents, coordinate releases and find anything across their Sanity projects. The second kind starts from nothing. According to the listing, a user can set up an entirely new project just by chatting with Claude, and that setup extends to the project's schemas, its content and its configuration.

Behind these uses sits a set of named tools. The listing shows 24 of them, and their names point to six subjects: documents, schemas, projects, datasets, rules and documentation. Each subject can be recognized in at least one tool name, as in `query_documents` for documents, `get_schema` for schemas, `create_project` for projects, `list_datasets` for datasets, `get_sanity_rules` for rules and `read_docs` for documentation.

The listing offers the connector through an "Add to Claude" button on its marketplace page.